With search result content blocks, a tool could hand Claude its search results together with proper source attribution, and Claude automatically cited those sources in its responses. Anthropic introduced the feature in beta on July 3, 2025, for retrieval-augmented generation (RAG) applications on the Claude Platform. The citations matched the quality of web search citations, and custom knowledge base applications no longer needed document workarounds.